**`thinking`, `effort` and where `adaptive` fits**

`thinking` and `effort` are independent parameters of the Claude API. With `thinking`, a developer determines whether Claude works in thinking blocks ahead of its answer. With `effort`, the developer determines how much work goes into the response as a whole. The term `adaptive` sits on the thinking side: it is a thinking mode. Effort levels are values like `low`, `medium` and `high`, and `adaptive` must not be passed as one of them.